**Q: If I ask the Claude API's activity summaries endpoint for September 1 through September 8, do I get one rolled-up total or separate rows? Is the 8th included?**

You get separate rows, and the 8th is left out. Get Activity Summaries (`GET /v1/organizations/analytics/summaries`) returns one entry per day in the `data` array. `starting_date` is inclusive and `ending_date` is exclusive, so `starting_date=2026-09-01` with `ending_date=2026-09-08` yields seven entries, September 1 through September 7. To include the 8th, set `ending_date=2026-09-09`.

Each entry is a `BetaAnalyticsSingleDayActivitySummary` object, and the entries are in ascending date order, with the oldest day first. The endpoint requires a Claude Enterprise plan and an API key with the `read:analytics` scope.